**A settings change that removes the unified experience**

For two months, staff at a software company have been starting chats that continue into cloud tasks without switching modes. An IT project manager reviewing next sprint's change list sees a ticket to turn on customer-managed encryption keys (CMEK) and assumes the two features are unrelated.

They conflict. The company uses the new unified Claude experience, the Enterprise feature listed in admin settings as Chat and Cowork unified. It isn't available to organizations with CMEK, and enabling it first makes no exception: if an organization turns on CMEK after turning on the new experience, the experience becomes unavailable.

Organizations with CMEK use chat and Cowork in their existing form instead. CMEK support for the unified experience is planned for a later release, so he should flag the trade-off and warn members before the ticket goes ahead.